**When someone says a claude.ai project is tagged "`cost_code` = `CC-4410`" in Claude Enterprise, what are those two halves, and can the right-hand side be anything?**

A project tag, in beta for Claude Enterprise, consists of a tag key and a value. The left half, `cost_code`, is the tag key: the category you report on. Be aware that claude.ai calls a tag key simply a "tag". The right half, `CC-4410`, is the value, meaning the code itself.

Whether the value can be anything depends on the tag key. Some tag keys take any valid value. Others keep a list and take only the values that appear on it.